**Worked example: planning a route through the Claude Cowork course for a team**

Priya leads a small operations team. She wants to capture how the team works in Claude Cowork and then share the result with her colleagues. She opens "Introduction to Claude Cowork", a course on Claude Academy (academy.claude.com), and reads its outline: four lesson groups named "Meet Claude Cowork", "Make Claude Cowork yours", "Use Claude wherever you work" and "Sharing and safety in Claude Cowork", with "Check your understanding" at the end.

Her first question is which feature suits her goal. Under "Make Claude Cowork yours" she finds two candidates. One lesson treats skills as the means of teaching Claude Cowork your way of working. The next treats plugins as the means of encoding a team's expertise. Because her goal concerns the team's shared knowledge, she marks the plugins lesson as the main one and keeps the skills lesson ahead of it, as the course orders them.

Her second question is what to study before she distributes anything. The sharing and safety group answers it with three topics, in this order: best practices for working safely, validating skills for plugins, and sharing what you build with your team. She adds all three to her plan.

Last, she checks how the course ends. There is only one quiz, "Quiz on Claude Cowork", with a listed time of 8 minutes, and a completion badge comes after it. She reserves a short slot for the quiz once she has finished "Wrap up and next steps".